**We haven't settled on how our app will hook into Zoom Phone. What has to be in place for each option?**

The Zoom Phone preflight runbook, found in the partner-built Zoom plugin in Anthropic's knowledge-work-plugins repository, calls these options integration surfaces and gives a check for three of them.

- **Smart Embed**, the surface loaded through an iframe or script: confirm that the iframe/script has loaded and that an approved domain is configured.
- **API/Webhook**: confirm that the access token is valid and that the webhook endpoint is reachable.
- **URI launch**: confirm that the endpoint uses a supported scheme and that the client is signed in.

These checks make up step 3 of the runbook, which is meant to be used before deep debugging begins.